Memory is tight on the small computer inside a train station information kiosk. Its Python program passes each piece of Claude's reply to the display process and never looks at the full answer again. Which way of streaming suits it?

The Anthropic Python SDK has two. `client.messages.create(..., stream=True)` returns only an iterable of the stream's events. It uses less memory because it does not build up a final message object, which matches the kiosk:

```python
from anthropic import Anthropic

client = Anthropic()

stream = client.messages.create(
    max_tokens=1024,
    messages=[{"role": "user", "content": "How do I read a timetable?"}],
    model="claude-opus-5-6",
    stream=True,
)
for event in stream:
    print(event.type)
```

The alternative, `client.messages.stream(...)`, adds helpers such as text accumulation and the final message. It becomes the better choice if the kiosk later needs each complete answer.